"Using LLMs to secure source code," Anthropic's May 2026 guide, advises matching sandbox isolation to the threat model. A discovery agent, which reads code looking for vulnerabilities, can run in a container. The target software and its proofs of concept (PoCs, artifacts that demonstrate an exploit) should run in a microVM such as Firecracker or in a full VM, with egress locked down so that nothing can reach production systems. Credentials such as `~/.aws`, `~/.ssh` and `.env` should never be available to the agent.